Six tool names that start with `any_` and end with `_created` appear together at the top of the tool list on one Claude marketplace listing. They cover affiliate networks, campaigns, flows, landers, offers and traffic sources, and read `any_affiliate_network_created`, `any_campaign_created`, `any_flow_created`, `any_lander_created`, `any_offer_created` and `any_traffic_source_created`. The listing is for the Voluum plugin, which links Claude with Voluum, a platform for performance-marketing tracking and analytics.